# Roots in the Model Context Protocol

In the Model Context Protocol (MCP), a *root* is a filesystem location, either a directory or a file, that a client points out to a server. The Roots feature standardizes this exchange. The client reports which locations it regards as relevant, and the server can concentrate its work on them. A server may ask any client that supports the feature for its list of roots.

Each root has up to two fields. The `uri` uniquely identifies the root and, in the `2026-07-28` specification, MUST be a `file://` URI. The `name` is an optional label that people can read.

```json
{
  "uri": "file:///home/user/projects/myproject",
  "name": "My Project"
}
```

Users usually meet roots through workspace or project configuration. An application might show a picker for choosing directories and files, and it might add automatic workspace detection based on version control systems or project files. MCP mandates no particular interaction model, so any interface pattern that suits the implementation is allowed.

Roots are not a sandbox. They give a server informational guidance and do not act as an access-control mechanism, and the protocol does not enforce that a server stays inside them.

The feature is deprecated as of protocol version `2026-07-28`, through SEP-2577. MCP's feature lifecycle policy keeps it in the specification for at least twelve months after that revision's release, and only then does it become eligible for removal. New implementations SHOULD NOT adopt it.